Jonas used Claude to tighten the wording of a manuscript and assumes the rule he followed at his last journal applies everywhere. He has also been asked to review a paper and wonders whether AI help is allowed there.

Lesson 21 of the Claude Academy course AI Fluency for Scientists (beta), "Find out what you have to disclose," takes 3 minutes and covers his situation. Many journals, funders and institutions now have rules on AI use. They address what you must disclose, who counts as an author, and whether you may use AI when reviewing other people's work.

Jonas's assumption is the risky part: the rules differ from one body to the next, and they change. The lesson has him survey three journals' policies with Claude, then examine one closely.